A freelance contractor, Hana, needs to control a meeting feature from her client's Windows app, but she cannot find a worked example for it. With one evening to read, she wants the single document that will help most.

For the Zoom Windows Meeting SDK, the `zoom-meeting-sdk-windows` skill points to `concepts/sdk-architecture-pattern.md` and labels it "THE MOST IMPORTANT DOC". The skill belongs to the partner-built Zoom plugin for Claude in the GitHub repository anthropics/knowledge-work-plugins.

Its reasoning is that this document teaches a universal formula that applies to all SDK features: get the controller, implement the event listener, then register and use it. Once a developer understands that formula, the skill says, any feature can be implemented by reading the SDK's `.h` header files. Hana would read the pattern first, then open the headers for her feature and apply the three steps.